Ruby developers who call Organization API endpoints through Anthropic's Ruby SDK got that support on 2026-08-26. Two other additions shipped that day: enums for the discriminators of discriminated union modules, and a new thinking display mode named `updates`, which was released in beta. The release that carried all three changes was version 1.66.0 of the Anthropic Ruby SDK.